"Anthropic Education Report: How people check Claude's work" is included in Claude Academy's AI Fluency collection. It asked 129 Claude Academy participants what discernment looks like when they work with Claude. The report found that checking Claude's work usually means verifying it against something external, that lack of domain expertise is the biggest barrier, and that errors caught too late spur new discernment habits.